**I never used to see GitHub account errors when launching a PR review with `claude ultrareview`. Has Claude Code always checked this up front?**

No. Before v2.1.248, Claude Code launched a pull request ultrareview without first checking whether a GitHub account was connected to your Claude account, or whether that account could read the PR's repository.

From v2.1.248, running `/code-review ultra <PR#>` or `claude ultrareview <PR#>` makes Claude Code ask the server about that access before creating the cloud session. It refuses the launch when no account is connected, when the connection expired, or when the account can't see the repository. Such a refusal doesn't spend a free run or bill usage credits.